**Decision guide: RAG alone or RAG with chain-of-thought for classifying tickets with Claude**

The Claude Cookbook guide "Classification with Claude" compares Python classifiers built on Claude Haiku 5.5 (`claude-haiku-5-5`), using a test set of 68 insurance support tickets in 10 categories. The measured results suggest an order in which to try the techniques.

**Add RAG when a plain prompt confuses similar categories.** A simple classifier that saw only the category definitions and the ticket scored about 70%. Retrieval-augmented generation (RAG), implemented as `rag_classify`, does three more things: it fetches the 5 most semantically similar training tickets with `vectordb.search(X, 5)`, writes them as few-shot XML examples and places them in the prompt before the classification request. Accuracy rose to 94%, and most categories became perfect or nearly so.

**Add chain-of-thought when errors survive good examples.** Some edge cases stayed ambiguous even with relevant examples present. Chain-of-thought (CoT) prompting asks Claude to "think out loud" before deciding, which helps it catch distinctions that a direct answer can miss. "I have a question about my bill" is a Billing Inquiry, while "This charge seems wrong" is a Billing Dispute, and telling them apart depends on intent and tone.

**What changes in the prompt.** `rag_chain_of_thought_classify` keeps the categories, ticket and retrieved examples, and swaps the final one-line instruction for this text:

```
First you will think step-by-step about the problem in scratchpad tags.
You should consider all the information provided and create a concrete argument for your classification.
Respond using this format:
<response>
<scratchpad>Your thoughts and analysis go here</scratchpad>
<category>The category label you chose goes here</category>
</response>
```

The request still passes `stop_sequences=["</category>"]`, so output ends after the label. On the same 68 tickets, this version reached 97%.